**Repo-synced plugins: scanned once or every time?**

*We sync plugins from a repository into Claude Enterprise and also add some to our organization's library by hand. When does security scanning run on these, and does it look inside?*

It runs per version. Whenever a sync brings in a new version of a repository plugin, skill and plugin security scanning checks that version. Skills and plugins added to your organization's library get the same treatment for each new version, no matter who adds them.

As for the contents, a plugin's scan covers both the skills and the hooks packaged inside it. MCP servers aren't scanned. All of this assumes scanning is turned on for your Enterprise organization.